**Invalid lines, blank lines and end of input on `--control-fd`**

The `--control-fd` channel of the Anthropic Sandbox Runtime (`srt`) carries one JSON config per line while the command runs. A line that is not a valid config is reported on stderr and dropped, and the previous config stays in force. The line itself goes to the debug log rather than the terminal. A blank line is ignored silently. srt exits with the wrapped command and does not wait for the writer to close the descriptor. End of input is not an error: the command continues under the config last applied.